**Q: What would disqualify a community MCP outright, and who has to be on the hook for reviewing it?**

In the Claude for Manufacturing plugin's access ladder for connecting plant systems, the Tier 2 evaluation of a community or third-party MCP server looks at the scope it requests and where it sends data. A server that sends data anywhere other than the system it connects to is ruled out; the ladder's wording is "A server that phones anywhere but the system is out." On ownership, the security review must belong to a named role at the customer, and that owner has to be in place before the server is wired in.